**Planning credentials before a plugin pilot**

Before scripting a pilot in Claude Enterprise, work out which organization holds the plugin. With several linked organizations, the Enterprise Admin API key that changes the plugin's installation settings must have been created in that organization. It can be a single key that also looks up the group, or a separate key used just for the changes. The restriction comes from `write:plugins`, the Plugins API scope for those changes, which reaches only its key's own organization. The lookup at `GET /v1/organizations/rbac_groups` relies on a different scope, `read:rbac_groups`.